**Avoid the default cloud account on a proxy VM**

Attaching the cloud provider's default account to a proxy machine is the choice to avoid when setting up traffic routing for Claude Code self-hosted sessions. The alternatives are leaving the machine without any cloud identity or creating a dedicated one limited to the permissions the proxy requires. This guidance applies to the Linux VM hosting the self-hosted Agent Proxy, which is currently in public beta.